Chain-of-thought reasoning is one method of the prompt improver, the Anthropic Console tool introduced on October 14, 2024. It adds a dedicated section to the prompt in which Claude thinks through problems systematically before responding, with the aim of improving accuracy and reliability. A related method, example enrichment, augments the prompt's existing examples with chain-of-thought reasoning that aligns with the newly structured prompt.